# One API beneath the CLI and the SDKs

Whatever tool a developer uses with Claude Managed Agents, the work ends up as requests to one set of REST endpoints, currently in beta. The Anthropic CLI drives those endpoints, and so do the SDKs.

At the top is `ant apply`. This CLI command syncs agent and environment definitions that are stored as files under version control, and most users should define agents and environments this way.

The SDKs cover more ground. Under the `beta` namespace (`client.beta.*` in Python and TypeScript, `client.Beta.*` in Go) they expose agents and agent versions; environments and environment work for self-hosted setups; sessions with their events, threads and resources; deployments and deployment runs; vaults and credentials; and memory stores with memories and memory versions.

At the bottom is the HTTP request, where three headers have to be present on a call to an endpoint such as agents or sessions:

```
Authorization: Bearer <key>
anthropic-version: 2026-10-21
anthropic-beta: managed-agents-2026-04-01
```

The first line carries the API key and can be replaced by `x-api-key: <key>`, since the endpoints take both forms. SDK releases that send version `2026-10-21` use the Bearer form shown here. The second line names an API version, and the date shown is one example of a value. The third line is the beta header that Managed Agents endpoints require in addition to the other two. An SDK adds it automatically for agents and sessions calls, whereas a hand-built request has to include it. Memory store endpoints are the exception to the value shown: they take `agent-memory-2026-07-22` instead.